**Where does my Claude Platform on AWS workspace ID come from? I was also planning to treat one workspace as global across AWS regions.**

That plan needs adjusting, because each Claude Platform on AWS workspace is bound to a single AWS region.

You create a workspace from the AWS Console after completing account setup, and the console prompts you to do so. The ID is then visible in two places: under **Workspaces** in the Claude Console, and in the **Workspaces** section of the Claude Platform on AWS service page in the AWS Console.

Workspace IDs start with `wrkspc_` followed by an alphanumeric identifier, such as `wrkspc_01AbCdEf23GhIj`. Note the workspace's region along with the ID, since your client configuration uses both.